Claude for PowerPoint needs to be activated by each user after an organization admin deploys it through the Microsoft 365 Admin Center. The menu path depends on the platform: on Mac it is Tools, Add-ins, and on Windows it is Home, Add-ins. After activating the Claude add-in from there, the user signs in and can start working.